**Q: I've shipped plenty of backend services, and toy demos don't help me much. Does Anthropic publish Claude Agent SDK agents that are structured more like something you'd run in production?**

Look at the cookbook agents. They sit in the `claude_agent_sdk` directory of the GitHub repository anthropics/claude-cookbooks:

https://github.com/anthropics/claude-cookbooks/tree/main/claude_agent_sdk

These are production-shaped reference implementations, and Anthropic's Agent SDK workshop recommends them as one place to start when you set out to build a real agent with the Claude Agent SDK. Note that this is a different repository from the Python SDK itself, which is anthropics/claude-agent-sdk-python. That repository's README and `examples/` directory are the starting point that the workshop lists just ahead of the cookbook agents.